Timestamps from a crossword-clue generator look inconsistent. After some failed Claude calls the next attempt starts quickly, and after others the pause is noticeably longer. The developer is about to add a fixed sleep to even things out.

The Anthropic Python SDK already paces its retries, using one of two rules. If the response includes a `retry-after` header, the SDK waits for the time that the header specifies. Otherwise it falls back on a short exponential backoff, a delay that grows from one attempt to the next. Uneven gaps in the log are consistent with those two rules.

These waits sit between the SDK's automatic attempts, of which there are up to three by default: the original request and two retries. The number of retries is set with `max_retries`, as in `client.with_options(max_retries=5).messages.create(...)`, and no sleep call is needed between them.